A business school lecturer is preparing a class on staged product launches. She noticed that when Claude gained the ability to remember past work, companies received it before individual subscribers, and she wants the reasoning to show her students.

At the launch of memory in the Claude app on September 11, 2025, Anthropic said that the feature introduces new safety considerations. It had designed memory to be useful in work settings while avoiding sensitive conversations and topics. It also described a phased approach, starting with teams at work on Team and Enterprise plans, so that the capabilities would be deployed responsibly. Anthropic said it would continue to evaluate and test how memory works across the different ways people use Claude before expanding availability. The next phase she can cite came on October 23, 2025, when the rollout to Pro and Max plans was announced.